Before cleaning up unused machine accounts in her Anthropic organization, Adaeze wants to know which account a nightly data job receives tokens for. Her current method is asking around in chat.

The job gets in through a federation rule, an authorization rule binding an external OIDC identity to Anthropic that mints an OAuth access token for a resolved target. The Claude API's beta Get Federation Rule endpoint, `GET /v1/organizations/federation_rules/{federation_rule_id}`, shows that target. Its example response contains:

```json
"target": {
  "service_account_id": "svac_01SDCCSbTxrXDpWc1phhtcfK",
  "type": "service_account",
  "service_account_name": "service_account_name"
}
```

Here `type` is `"service_account"`, the `service_account_id` begins with `svac_`, and `service_account_name` gives the name. Adaeze can check the ID against her cleanup list. She must call with an OAuth access token scoped `org:admin`, from `ant auth login --scope org:admin` or a workload identity federation rule, because Admin API keys are not accepted.